**Leftover fields from a copied entry**

To save time, a platform engineer named Dele duplicated another server's block in his company's Claude Desktop on 3P managed configuration and reworked it for Microsoft 365. He filled in the tenant and client identifiers but left the old block's `url` line in place. After deployment, the Microsoft 365 connector was absent from settings on his Linux workstation.

The local Microsoft 365 connector is a server that ships inside Claude Desktop and runs as a local process on the device. Claude Desktop rejects its entry during configuration parsing when a `url`, `transport`, or `command` field is mixed in, and a rejected entry never shows in settings. Any one of the three fields is enough.

Dele deletes the stray field and checks for the other two. A line in `main.log`, under `~/.config/Claude-3p/logs/` on Linux, names the dropped entry.